**Claude Mythos 5.2 and who can use it**

Claude Mythos 5.2 (`claude-mythos-5-2`) is the counterpart to Claude Fable 5.2 and has the same capabilities. It is available only to organizations verified through Anthropic's verification programs, such as the Cyber Verification Program. A team migrating from Claude Mythos 5 should confirm that its organization has access to Claude Mythos 5.2 before it switches model IDs.